**Q: How do I get a per-person cost-to-value number for Claude Code?**

The Claude Code ROI guide in Anthropic's claude-code-monitoring-guide repository treats `user.account_uuid` as the developer ID and sums four telemetry metrics per developer: cost, pull requests, commits and lines added. Its pseudocode then divides total cost by commit count and by lines added:

```
developerId = user.account_uuid
totalCost = sum(claude_code.cost.usage) by (developerId)
prCount = sum(claude_code.pull_request.count) by (developerId)
commitCount = sum(claude_code.commit.count) by (developerId)
linesAdded = sum(claude_code.lines_of_code.count{type="added"}) by (developerId)
avgCostPerCommit = totalCost / commitCount
avgCostPerLine = totalCost / linesAdded
```

Read the two ratios with care. The same guide rates commit count as medium reliability, because commit practices vary by team, and lines of code as low reliability, because refactoring may reduce lines while improving quality.